Schemas that point to shared definitions do not fit the Claude Managed Agents (beta) API when an MCP tool is declared as a custom tool, because `input_schema` refuses `$ref` and similar reference keywords wherever they appear. Each referenced definition must be written out in place, and this has to happen before the declaration is made. The schemas to look for are the ones that a generator such as Pydantic has factored into `$defs`.